A credit union's housekeeping job deletes a row from its internal directory whenever a request about a Slack workspace's Claude settings answers "not found". One morning it erases a branch that is plainly still chatting in Slack.

The job reads too much into the status code. The Claude Tag API, a beta for Claude Enterprise organizations only, sends an identical `404` for a channel or workspace that doesn't exist and for one that your organization doesn't own. Ownership lasts while the connection that an organization owner made in claude.ai is active.

For a lookup by Slack ID through List Slack Workspaces or List Slack Channels, a `404` means that the workspace isn't yours, or that it is one of the Slack Enterprise Grid workspaces that aren't set up in Claude Tag. The job should flag the branch for a person to review instead of deleting it.